**Optional guidance for Poptin embedded forms**

Users who want guidance on embedded forms with Poptin can get it as an optional part of a plugin in the Claude plugin marketplace. The guidance comes in a package of 12 skills whose main subjects are website form design and form copywriting. Automations.app offers that package under the name Form Design & Copy, and its listing mentions Poptin by name.